The same bedtime story gets a pass on Monday and a fail on Tuesday, though not a word of it changed. A developer of a children's story app on the Claude API files this under minor annoyances, reasoning that the wobble only blurs the scores a little.

An audit of a Claude API eval ranks it higher. The judge, the component that scores each output, is non-deterministic here, since identical input gets different grades. A non-deterministic judge sits among the most serious defects, those likely to make the numbers actively misleading. It shares that level with reachable ground truth, a split selected by score and infrastructure errors scored as failures. It is not grouped with the lesser issues that add noise or limit generality without flipping conclusions. The developer moves it to the front of the report and cites the story's case ID.